A regional bank's head of engineering has inherited a payments system written decades ago in COBOL, and the people who built it have retired. She wants a guided way to bring it up to date rather than improvising one. The Claude marketplace on claude.com lists a plugin meant for this job, called Code Modernization. Its listing describes it as "Guided modernization for any legacy codebase," where legacy means older software that is still in use. COBOL is one of the examples it names, along with legacy Java/C++ and monolith web apps, meaning web applications built as one large unit. Because the plugin is described as covering any legacy codebase, her team could also consider it for the aging Java services that sit beside the COBOL system. The marketplace page offers an option to install it and a link to view the plugin source.